**What happens if the Claude add-in in Word can't fetch our list of blocked labels? I assumed it would refuse to read anything until it had the list.**

That assumption is mistaken. Under Claude's sensitivity label blocking, a public beta announced for Enterprise plans on November 18, 2026, an add-in that can't load the organization's list of blocked Microsoft Purview labels may let Claude read blocked content until the list loads. This applies to Claude for Word, Excel, PowerPoint, and Outlook. It is one of the limits of a feature that Anthropic offers on a best-effort basis.